Daniel is the web manager at a museum, and several colleagues rely on the visitor reports he maintains. He would welcome help repairing problems in the site's analytics, but he doesn't want a tool changing anything before he has agreed to it.

According to its listing in the Claude plugin marketplace, GA4 Audit by Markifact puts his consent first. The plugin audits a Google Analytics 4 (GA4) property from within Claude, and the listing says it "fixes what it can after your approval."

That phrase carries two conditions. Fixes come after the user approves them, so Daniel's go-ahead precedes the changes. The plugin also fixes only what it can, so the listing does not promise a repair for every problem. The audit itself consists of 58 checks, each scored Pass, Evaluate or Fail.